**Generate first, fix later: isn't it faster to get fifty synthetic eval prompts now and tweak the weak ones?**

That order usually costs more. Eval inputs for a Claude app that are synthesized with no real examples to anchor on come out simplistic, and steering them afterwards takes more of your effort than writing the cases would have.

Put the small amount of work up front. Supply three to five real examples and a sentence describing what makes a case hard in your domain, then have variations of those synthesized. Synthesis remains the lowest-fidelity source of inputs, so if you have usable production transcripts, bug reports or support tickets, draw on those before generating anything.